Held-out score close enough to the current setup, cost lower by a preset amount, and the predicted cause of the saving visible in the measurements: a change to a Claude-powered app needs all of these before an eval-driven cost search accepts it. Meeting two conditions leaves a prompt edit, effort cut or model swap rejected. The conditions are the adoption gates called quality band, cost margin and mechanism, and they are written down before round 1 starts.